To have Claude notified of new lines in an application's error log throughout a Claude Code session, a plugin can run `tail -F` as a background shell command whose output is delivered to Claude as notifications. By default it starts with the session and continues until the session is over. A `when` field can delay it until a named skill first runs. This plugin component is called a monitor:

```json
[{"name": "error-log", "command": "tail -F ./logs/error.log", "description": "Application error log"}]
```